A customer's key on Claude Platform may at some point be unusable, and certain data is kept independent of it so that the customer can still maintain compliance. That data is the Activity Feed, audit logs, and telemetry network traffic like OpenTelemetry, all encrypted with Anthropic's key. An OpenTelemetry destination's name, request headers, and endpoint URLs are likewise under Anthropic's key, and the API never returns the write-only header values. All of this sits outside customer-managed encryption keys (CMEK).